A developer who wants Claude to iterate well over the long term, on an agent task that outlasts a single context window, should ask for tests first and implementation second. Claude should also be told to keep track of those tests in a structured format. A JSON file does the job, and Anthropic's prompting guidance uses `tests.json` as the example.